A designer who codes asks Claude Code to build a landing page. The markup looks reasonable, yet the rendered page has overlapping buttons, and she keeps describing the visual problems in words.

For frontend work, the fitting tool is the Claude Code Chrome extension, which lets Claude use a browser. The Claude Code team compares Claude to any other engineer: someone asked to build a website without a browser will probably not make it look good, while someone with a browser will iterate until it does. The team uses the extension every time they work on web code.

She can download it for Chrome or Edge at code.claude.com/docs/en/chrome. With the extension installed, Claude has a way to check the page in a browser and keep iterating until the site looks right.